# The `@` reference in Claude Code

An `@` reference places material in a Claude Code conversation directly from your message, without waiting for Claude to read it.

**Files.** The most common target is a single file:

```text
Explain the logic in @src/utils/auth.js
```

The file's content is included when it fits within the token limit of the Read tool, which is 25,000 tokens by default. A text file larger than 256KB is not included. A file reference brings along one more thing: any `CLAUDE.md` in the referenced file's directory and in its parent directories is added to the context. In the example above, a `CLAUDE.md` in `src/utils` or in `src` would be added.

**MCP resources.** The same symbol reaches resources from MCP (Model Context Protocol):

```text
Show me the data from @github:repos/owner/repo/issues
```

**Writing references.** A file path may be relative or absolute. Typing `@` brings up a menu of suggestions, and pressing Tab completes the path. Several files can appear in one message, as in "@file1.js and @file2.js".

**Interaction with hooks.** Including a file through `@` involves no tool call. For that reason, `PreToolUse` hooks, which run before Claude uses a tool, do not run for the included file. Anyone who depends on those hooks to govern what Claude reads has to take one of two extra steps: block the specific paths, or stop `@` references from including files.